Raj wrote a Claude Code plugin with three skills and an agent, but only some of them seem to be available. He can't tell which pieces Claude Code picked up and which it rejected.

Running `/plugin` inside the session answers both questions through two tabs:

- **Installed** lists his plugin. Its details show the components Claude Code found, where components are parts such as skills, agents, hooks, and MCP servers.
- **Errors** lists what failed to load and gives the reason, for instance a path in the `plugin.json` manifest that doesn't exist.

Raj compares the components under **Installed** with what he wrote, then reads **Errors** for the cause of anything missing. Once he has corrected the files on disk, `/reload-plugins` in the same session applies the edits.